**Q: I work with stacked branches, three or four deep, each with its own pull request. Running Claude Code's review on every branch separately is getting old. Can it review the whole stack at once?**

Yes, starting with Claude Code 2.1.352, which added the `--stack` flag to the `/code-review` command. It reviews a branch and the branches it is stacked on in one run, and it groups the findings by branch so you can tell which layer each one belongs to.

```
/code-review --stack
```

Add `--comment` if you want the findings posted. Each finding then goes to the pull request of its own branch:

```
/code-review --stack --comment
```